Edits from `/claude-api latency-optimize` are arranged so that any one of them can be reverted alone. The claude-api skill's latency workflow leaves them uncommitted in the working tree of the Claude API project, and it either applies them one change at a time or keeps each as its own patch. Until an edit has been measured, its status is that of a proposal. The workflow asks the user before it commits anything or switches branches.